# Design note: RAG in Claude projects as an automatic mode

Claude projects handle their uploaded knowledge in one of two ways. In-context processing applies when the knowledge fits within the context window. Retrieval augmented generation (RAG), offered on the paid Pro, Max, Ultra, Team, and Enterprise plans, has Claude search the uploads for the information that a question needs. Several properties make the switch between them something a user can leave alone.

**Size determines the mode.** The amount of project knowledge decides whether RAG is used, and activation is handled automatically instead of being chosen by the user. Whenever possible, a project stays with in-context processing for optimal performance.

**Quality is consistent across modes.** Having RAG enabled does not lower response quality. Accuracy remains consistent with in-context processing, and optimized retrieval keeps responses quick as files accumulate. A team does not have to weigh a larger project against worse answers.

**A project's age is irrelevant.** Every existing project benefits from RAG automatically when its knowledge exceeds context limits. A project started long ago gains the extra capacity in the same way as one created today.

**Other features stay available.** RAG is compatible with all Claude features. Web search, extended thinking, and Research all work in a RAG-enabled project.

For a team planning how to use projects, the practical consequence is that a rollout needs no step for enabling RAG and no migration of older projects. Workflows that combine project knowledge with web search or Research keep working after a project grows past the context window.